**Q: My understanding is that Claude Code only ties a session to a pull request if Claude opened it on GitHub. We're on GitLab, and half our PRs are opened by people. Are we out of luck?**

No, the link is broader than that. Claude Code links a session to a pull request when Claude creates it with `gh pr create`, and also when Claude creates it with `glab mr create`, so both commands count. A link is also made when Claude works on an existing PR, so Claude doesn't have to be the one that created it.

Once a session is linked, `claude --from-pr 1234` (with your own number) opens the session picker filtered to sessions linked to that PR.